# Decision guide: rolling out Claude Desktop for Claude for Government

IT teams at agencies leaving Claude for Government Web, the retired web app, face these choices.

**Can some users stay in the browser?** No. People use Claude in the Claude Desktop app, which holds Chat, Cowork, and Code, and the agency's IT team deploys it. The browser is only for signing in, viewing one's account, and administration.

**Which app goes on the devices?** The same Claude Desktop app that is used everywhere. A separate government app doesn't exist. What ties the app to Claude for Government is a set of managed settings that the IT team deploys.

**Does it matter when the managed settings arrive?** Yes. Until a device has them, Claude Desktop presents the regular claude.ai sign-in. A user who opens the app on such a device isn't yet connected to Claude for Government.

**Must every feature launch on the same day?** No. An agency can roll out Chat first and enable Cowork later. Choose that order if some devices aren't ready for Cowork.

**What should the rollout message ask of each user?** Three things, the last of them optional:

1. Install Claude Desktop, or receive it from IT.
2. Choose **Sign in with your organization**.
3. Run the Claude for Government Web import to copy their own conversations and projects from the web app.